Karim builds a casting database for a small theatre company. His prompt ends with a sentence asking Claude to use his extraction tool, and he would like the request itself to state which tool he means. The `tool_choice` parameter of `client.messages.create` in the Anthropic Python SDK selects a specific tool by name.

The unknown-keys example in the Claude Cookbook's JSON extraction recipe (April 3, 2024) passes it next to `model`, `max_tokens=4096`, `tools` and `messages`:

```python
response = client.messages.create(
    model="claude-haiku-5-5",
    max_tokens=4096,
    tools=tools,
    tool_choice={"type": "tool", "name": "print_all_characteristics"},
    messages=[{"role": "user", "content": query}],
)
```

The `type` is `"tool"`, and the `name` is that of the tool defined in `tools`. Here that is `print_all_characteristics`, which has the open-ended schema `{"type": "object", "additionalProperties": True}`. The variable `query` holds the prompt, which in the recipe still ends with "Now use the print_all_characteristics tool."